Three graphics crashes in quick succession became the trigger, on most Windows PCs, for Claude Desktop to turn off hardware acceleration. That behavior arrived with v20.24353.0 on 2027-01-05. A user who wants acceleration again opens Help > Troubleshooting and removes the check from Disable Hardware Acceleration.